`SessionStart` and `SessionEnd` are hook events whose availability in the Claude Agent SDK depends on the language. The TypeScript SDK lets you register them as callback hooks, meaning functions in your own code that the SDK calls. The Python SDK doesn't, because its `HookEvent` type omits both names. A Python application can use them only as shell command hooks, defined in a settings file such as `.claude/settings.json`.